**Q: I remember Claude's Amplitude connector having several query tools and several chart-rendering tools. Is that so?**

No, there is one of each. On the Amplitude connector's listing in the Claude marketplace, the only tool whose name begins with `query_` is `query_amplitude_data`, and the only one that begins with `render_` is `render_amplitude_chart`. A third tool, `run_amp`, is likewise alone under its prefix, `run_`.

The spelling differs among the three: the first two write out `amplitude`, while `run_amp` uses the short form. A separate tool, `get_amplitude_charts`, also has charts in its name, but it belongs with the connector's "get" tools and uses the plural, whereas `render_amplitude_chart` is singular.